**The Java client change of 2026-06-04**

Between the release that added claude-opus-4-8 (2.35.0, 2026-05-28) and the one that marked Claude Opus 4.1 as deprecated (2.37.0, 2026-06-05), the Anthropic Java SDK shipped a client-level feature on 2026-06-04. That feature, in version 2.36.0, was support for interceptors.